**Q: My agent hook is told to run `npm test`, but the command gets denied. I assumed Claude Code would pop up a permission prompt like it normally does. Why doesn't it?**

Agent hooks, the experimental `type: "agent"` hooks that spawn a subagent to check a condition, run in `dontAsk` mode. In that mode Claude Code denies commands that need approval rather than asking you about them, so waiting for a prompt won't help.

The fix is to approve the command ahead of time with an allow rule. For a test suite run through npm, add a rule such as:

```
Bash(npm test *)
```

With that rule in place, the hook's subagent can run your tests and check the results before returning its decision.